The `id` field of a request in the Model Context Protocol (MCP) specification 2026-07-28 follows three rules. A request MUST include it, as a string or an integer. It MUST NOT be `null`, which is a difference from base JSON-RPC. It also MUST NOT match the ID of any other request that the sender has issued and has not yet received a response for.

```typescript
{
  jsonrpc: "2.0";
  id: string | number;
  method: string;
  params?: { [key: string]: unknown };
}
```